MCP server definitions copied from VS Code's `mcp.json` won't load in Claude Code as they are, because VS Code lists them under a top-level `servers` key. Location matters too: a project MCP file stored inside the `.claude/` folder is never loaded. For project servers to load, rename the key to `mcpServers` and keep the configuration at the repository root in a file called `.mcp.json`.